A top-N ranking of skills needs no explicit direction: when `order_by` names a metric such as `invocation_count`, the Claude API sorts descending by default. The endpoint's own sort column, `skill_name`, defaults to ascending instead. To override either default on the beta endpoint `GET /v1/organizations/analytics/skills` (Claude Enterprise plan, `read:analytics` key), send `asc` or `desc` in the `order` query parameter, which acts on the default field if `order_by` is absent. Requests that also use `group_by[]` or filter on `product`, `rbac_group_id` or `user_id` get a 400 when they include it.